**Debugging someone else's Claude Managed Agents session, and I need to log what it has attached. How do I read the IDs out of the resource list with the Anthropic Java SDK?**

Loop over `.data()` on the result of the beta list call. Every entry is a discriminated union, a value that holds one of several types, so check which type it is and then unwrap it:

```java
var listed = client.beta().sessions().resources().list(session.id());
for (var entry : listed.data()) {
    if (entry.isFile()) {
        var f = entry.asFile();
        System.out.println(f.id() + " " + f._type());
    } else if (entry.isGitHubRepository()) {
        var repo = entry.asGitHubRepository();
        System.out.println(repo.id() + " " + repo._type());
    }
}
```

Pair `isFile()` with `asFile()`, and `isGitHubRepository()` with `asGitHubRepository()`. Both unwrapped variants expose `id()` and `_type()`.